**Decision guide: which part of the latency toolkit do you need now?**

Running `/claude-api latency-optimize` starts the claude-api skill's workflow for cutting time per completed task in a Claude API project. Three reference files and one script support it, all in `shared/latency-optimization/`. Pick by the question in front of you, and open a file only once that question comes up.

| Your question | Open |
|---|---|
| Would this kind of change suit my workload, and what could go wrong? | `levers.md` |
| How do I time it properly? | `measuring.md` |
| How long does this one request shape take? | `latency_probe.py` |
| Which of these many changes comes out ahead? | `search.md` |

**One idea to assess.** A lever is a kind of change that may shorten the wait. Go to that lever's heading in `levers.md`, where the entry gives four things: what the lever is, when it suits, what it risks, and which docs page to fetch. Fetch that page in the current session, because availability, parameters, headers, limits and prices can change, and the fetched page takes priority.

**A long list of ideas.** When many candidates compete, use the procedure in `search.md`, which weighs them against each other on an eval, the project's test of answer quality. A candidate counts as a win only if the eval shows that quality held and a measurement shows that the wait fell on this workload.

**Work that belongs elsewhere.** The latency workflow can hand over to four other workflows: `build-eval`, `prompt-audit`, `hillclimb` and `preserved-thinking-migration`. The user's agreement to a handover only starts the other workflow. Its sign-offs and billed runs each still need their own yes.